**Q: Which Claude models were already retired before 2026 began? I'm pruning the oldest entries from our internal docs first.**

Five model IDs were retired during 2025, in two rounds. On Jul 21, 2025, three went at once: Claude 2.0 (`claude-2.0`), Claude 2.1 (`claude-2.1`) and Claude Sonnet 3 (`claude-3-sonnet-20240229`). On Oct 28, 2025, Claude Sonnet 3.5 followed under both of its IDs, `claude-3-5-sonnet-20240620` and `claude-3-5-sonnet-20241022`.

These dates apply to the Claude API, Claude Platform on AWS, Claude Models on Google Cloud (Anthropic managed) and Microsoft Foundry, where all five IDs are no longer available. If your docs have pages for Amazon Bedrock or Claude Models on Google Cloud (Google managed), treat them separately, because those platforms set their own retirement schedules.